**Building a simple live log for a Claude Managed Agents session in C#: agent text to stdout, errors to stderr. What do the two cases look like?**

Agent text arrives in `BetaManagedAgentsAgentMessageEvent`. Unwrap each content block's `.Value` and keep the text blocks. Errors arrive as `BetaManagedAgentsSessionErrorEvent`, with the type at `error.Error.Type.Raw()`. Put both in the `switch` on each stream event's `.Value`:

```csharp
case BetaManagedAgentsAgentMessageEvent message:
    foreach (var text in message.Content.Select(b => b.Value).OfType<BetaManagedAgentsTextBlock>())
        Console.WriteLine(text.Text);
    break;
case BetaManagedAgentsSessionErrorEvent error:
    Console.Error.WriteLine($"Session error: {error.Error.Type.Raw()}");
    break;
```

Log the error and stay in the read loop. If a Claude Managed Agents (beta) session gives up, an idle or terminated event follows the error, so your loop has to keep reading to see it.